I've negotiated a few vendor contracts, and I want to be precise here. Both Claude Marketplace purchases and linked billing can draw on our Anthropic commitment, so what does each one actually pay for?

They pay for different things. When you buy through Claude Marketplace, which is in limited preview and requires eligibility, your commitment goes toward the partner's product itself. Linked billing, which is in beta, covers the Claude usage inside that product: Anthropic bills your Claude Platform organization directly for that usage, and the charge can count toward your commitment. Under linked billing, any subscription that the partner's product charges is billed separately, so linking your organization doesn't cover the partner's subscription fee.